**Questions about ECDSA and ML-DSA-65 keys in the Access Transparency transparency log**

The transparency log is a beta part of Access Transparency, read through the Compliance API. Its checkpoints are signed notes, and `GET /v1/compliance/transparency_log/keys` lists the signing keys in `log_keys`.

**Is the same input signed under both algorithms?**
Both cover the note body, the bytes before the checkpoint's blank line, but in different forms. An `ml_dsa_65` key yields an ML-DSA-65 signature as defined in FIPS 204, taken over the body with an empty context string. An `ecdsa_p256_sha256` key yields an ASN.1 DER ECDSA P-256 signature over the body's SHA-256 digest.

**How does `verifier_key` mark the key type?**
The string has the form `<origin>+<key_hash>+<base64 key>`. Decoded, the last part starts with a type identifier ahead of the DER public key: `0x02` for `ecdsa_p256_sha256`, and `0xff` plus the text `axt.anthropic.com/ml-dsa-65` for `ml_dsa_65`.

**Can existing tooling read these strings?**
The ECDSA string works with any tlog-tiles tooling that supports ECDSA note keys. The Go `github.com/transparency-dev/formats` module is one example.

**What if a verifier lacks ML-DSA-65 support?**
It reads the entry's `algorithm` field and skips that key before parsing `verifier_key`.

**Where is the active key of each type in the array?**
The array opens with ECDSA keys, followed by other algorithms, and it is never empty. The first key of any algorithm is the one that signs new checkpoints, with the rest ordered newest first.

**Does a second key mean the first was retired?**
Not necessarily. Anthropic can add a key alongside the current one, and `log_keys` includes such a key only after it has started signing. The ML-DSA-65 key `acf4766b` signs alongside the ECDSA key `1dff5fe4` from February 5, 2027.